**How much a tracker built in Claude can hold**

A tracker with many tiny entries could reach 25,000 saved records (called documents) before it reaches 100 MB, while one with large entries could hit 100 MB first. Those two figures are the default storage limits for a Claude artifact, and the first one reached applies. They concern artifacts that store data on Pro, Max, Ultra, Team, or Enterprise plans, on the web or in Claude Desktop. An artifact made in a chat before September 16, 2026 is a legacy artifact and is held to 20 MB of text instead.